**What makes a directory count as an eval case**

Either of two files marks a directory under a Claude Code plugin's eval directory as a test case: `prompt.md` or `case.yaml`. Having both is also allowed. Because these are ordinary files, a suite that Claude produced through `claude plugin eval init` stays editable afterward, and you can read it, revise it, and extend it by hand. A directory such as `evals/first-case/` that contains `prompt.md` is what `claude plugin eval` calls a case.